**Is there an API call that shows me all the environments I've set up?**

Yes. The Claude API has a List Environments method, which you call with `GET /v1/environments`. It is a beta endpoint, and the documented example request sends the Managed Agents beta header `anthropic-beta: managed-agents-2026-04-01`. Results are paginated, so a single request returns one page of environments and a token for the following page. Without any query parameters you get up to 20 environments, with archived ones excluded. To see everything, keep requesting pages until the response's `next_page` field comes back as `null`.